**Q: Weird one. `claude-opus-5-5` answers fine, but the identical body sent to Mythos 5.1 gets a 400 every time. Which field is it choking on?**

It may be no field at all. Mythos 5, 5.1 and 5.2, Fable 5, 5.1 and 5.2, and Claude Opus 5.6 (unless your organization is authorized) return a 400 on every Claude API request when the organization is set to zero data retention (ZDR) or to a retention period below 30 days. In that case the payload isn't the problem, and editing it changes nothing.

`claude-opus-5-5` has no such requirement, which fits what you see. The fix is to use a model without the requirement, such as `claude-opus-5-5`, unless you choose to turn retention on for the organization.